# Troubleshooting: `token exchange failed with status 401` from `mcp-publisher login http`

**Symptom.** Logging in to the official MCP Registry (in preview) with HTTP authentication ends in `token exchange failed with status 401`, yet `/.well-known/mcp-registry-auth`, the verification file on your domain, loads correctly in every client you try.

**Why it happens.** The Registry downloads that file from its own infrastructure. Success from your machine shows only that your machine can reach it. When the Registry cannot use the endpoint, login fails with this 401, and the error also carries the Registry's own fetch failure. Examples are `dial tcp <ip>:443: i/o timeout`, `HTTP 403: failed to fetch key from ...` and `HTTP 301: failed to fetch key from ...`.

**Reproduce the request.** Ask for the file the way the Registry does, ideally from a network other than your own:

```bash
curl -sS -o - -w '\n%{http_code}\n' \
  -H 'Accept: text/plain' \
  -A 'mcp-registry/1.0' \
  https://example.com/.well-known/mcp-registry-auth
```

**Check these usual causes.**

- A WAF, bot-management or "under attack" rule may be challenging or blocking non-browser clients.
- An `AAAA` (IPv6) record may point at an unreachable address. If none of the domain's public addresses can be reached, verification fails, even when IPv4 works in a browser.
- The domain may resolve to a loopback, private, link-local or carrier-grade NAT range. The Registry refuses these by design, so the endpoint needs a public address.

**Fix.** Let plain HTTPS clients through for `/.well-known/mcp-registry-auth`, serve that path with no redirect, and run the login again.